The spend-cap 429 is a variant of the Claude API's `rate_limit_error`. It appears when an organization reaches the monthly spend cap of its usage tier. Two traits distinguish it from an ordinary rate-limit 429. It arrives without the `retry-after` header, which normally states how many seconds to wait, and retries keep failing until access resumes. It is the exception to the rule that 429 errors are retryable.